A SQL developer studying how a fraud screen compares a plan's claims with public rule tables wants to know how both datasets end up in one session, and whether the public tables are opened for writing. In the fraud-detection skill of Anthropic's anthropics/healthcare repository, the detectors attach two DuckDB files, as the LOAD-CLAIMS.md guide shows:

```sql
ATTACH '<dataRoot>/data-cache/reference/<q>/reference.duckdb' AS ref (READ_ONLY);
ATTACH '<dataRoot>/data-cache/corpus.duckdb'                  AS corpus;
```

The first statement attaches the public reference tables under the alias `ref`, and its `(READ_ONLY)` option opens that database read-only. The second attaches the payer's claims corpus, the database filled during onboarding, under the alias `corpus`, without that option. In both paths, `<dataRoot>` is a placeholder, as is `<q>` in the reference path.